**Incident review (hypothetical): the message that went out with no prompt**

*Setup.* A Python agent used `claude-opus-5-6` with the beta computer toolset in Anthropic's SDK. Its driver, `MyDesktop`, controlled a desktop with a chat application open. Approvals went through this callable, where `ask_user()` and `shown()` are application helpers that prompt a person and format the input:

```python
from anthropic.tools.computer import BetaComputerConfirmContext

KEYBOARD = {"type", "key", "hold_key"}
ASK_FIRST = KEYBOARD

def confirm(context: BetaComputerConfirmContext) -> bool:
    if context.member not in ASK_FIRST:
        return True
    detail = shown(context.input.to_dict())
    return ask_user(f'Allow the "{context.member}" tool with this input?\n{detail}')

desktop = MyDesktop(display, confirm=confirm)
```

*Event.* An operator approved a `type` call that filled in a draft. The next call was a `left_click` on Send, and nobody was asked.

*Cause.* `context.member` holds the tool's name, and `left_click` wasn't in `ASK_FIRST`, so the function returned `True`, as it does for every unlisted tool, including tools added later. It had no means of knowing that the click mattered: `confirm` receives the tool and its input, never the screen. Sending a message or making a purchase looks like any other `left_click`, `type`, or `key`.

*Fix.* The approval list must follow from the applications Claude can reach. With chat in reach, clicks joined the list:

```python
CLICKS = {
    "left_click", "right_click", "middle_click", "double_click",
    "triple_click", "left_click_drag", "left_mouse_down", "left_mouse_up",
}
ASK_FIRST = KEYBOARD | CLICKS
```

*Related risk.* Screen content steers the next action, so an incoming notification could try to trigger such a click or direct typing into the wrong window. The team now handles everything on screen, window titles and clipboard text included, as untrusted, and never runs or forwards it unchecked.